Editors at a cycling magazine research articles in claude.ai, and a developer there pulls their chats, uploaded files, and projects into a searchable idea library through Anthropic's Compliance API. One chat from last month has vanished, although older ones are still available.

Two things determine how long this material lasts. Chat, file, and project content from claude.ai follows the organization's retention policy, unless a user deletes it sooner. An editor deleting the conversation would therefore explain why a recent item is gone while older items remain.

The policy itself is set in claude.ai, on the **Data and privacy** page under **Organization settings** (https://claude.ai/admin-settings/data-privacy-controls). The developer checks the period configured there and treats it as the upper bound, since user deletion can shorten it for any item. This retention model is separate from the legacy zero data retention (Legacy ZDR) and HIPAA arrangements.